**Two things called streaming**

Tariq is building a homework tutor for a language school with the Claude Agent SDK. Students complain that they stare at an empty box until an answer appears, and he wants the words to show up as Claude writes them. He sees the term "streaming input" and assumes it is the fix.

It addresses the other direction. In the Agent SDK, streaming input covers the messages that an application sends to Claude: it keeps a session open so the app can send several messages, attach images, or interrupt a response. Showing Claude's response as it is generated is a separate topic, called streaming responses in real time, and that is the one that matches the students' complaint.

Tariq's tutor holds a conversation, so streaming input still suits it for sending each student's follow-up questions to the same running session.